Accelerate for Agentic Cloud Operations, Caylent's managed services offering, uses Claude on Amazon Bedrock AgentCore for cloud operations work. Anthropic's Caylent case study credits it with two results: Claude expedited 70% of remediation work, and it cut mean time to resolution by 40%. The case study adds that Caylent's engineers meanwhile focus on work that moves the business forward.